Each Monday, Fatima, a customer success manager, starts over with Claude on the same account review. She supplies the same reference files, retypes her formatting rules from a saved note, and recaps what was decided last time.

A Project as the working location in Claude Cowork suits this recurring work. The working location is where Cowork reads context from and saves finished work to, and a Project keeps its own files, instructions, and memory across sessions. Fatima creates one from Projects in the sidebar. She then selects Work in a folder in the chat bar and picks the Project. Her reference files and formatting rules belong to the Project, and its memory carries over from one session to the next, so the weekly recap note is no longer needed.